**Webhook mode setup in the MCP Events client SDK**

Webhook mode in the MCP Events extension has the server POST signed events to a callback URL. The non-normative SDK guidance of SEP-3415 (created 2026-10-05) sets it up in order. First the client SDK generates a `whsec_` secret. Next it registers that secret, or its derivation input, with the gateway. Then it calls `events/subscribe` with:

```
delivery: {url, secret}
```

The response contains the subscription `id`, which the server derives and which is used for routing.